**Claude Opus 4.1, Sonnet 4.5 and Opus 4.5 in the Ruby SDK**

`claude-opus-4-1-20250805` was added to the Anthropic Ruby SDK in version 1.4.0 (2025-08-05); version 1.45.0 (2026-06-05) later marked Claude Opus 4.1 as deprecated. Claude Sonnet 4.5 came in version 1.10.0 (2025-09-29) along with context management features. Version 1.16.0 (2025-11-24) added Claude Opus 4.5, Effort, advanced tool use features, Autocompaction and Computer Use v5.